**Can a single Microsoft Foundry hosting option give me both Claude Opus 5.5 and Claude Mythos 5.2 at fast speed?**

No. The two hosting options have no fast mode model in common. Microsoft Foundry (hosted on Azure) lists only Claude Opus 5.5 for fast mode, which is Claude's option for higher output tokens per second. Microsoft Foundry (hosted on Anthropic) lists only Claude Fable 5.2 and Claude Mythos 5.2. Your pair therefore spans both options.

In each case the status is available and access is through the Messages API; neither option lists fast mode for Managed Agents. Requests work the same way on both: target a deployment of the fast mode model, whose ID ends in `-fast`, and do not include `speed`.